A marketing operations analyst at a large retailer has been asked which parts of campaign work might soon lean more on AI agents, and she is reading how vendors plan to use Claude. Anthropic's customer case study on Gradial gives her one company's plan. Gradial is an AI-native platform whose agents carry out the operational work between a marketing brief and a live campaign for enterprise teams.

At the time of the case study, Gradial was expanding Claude's role across its execution stack. Three areas were named in particular: campaign execution, cross-channel content optimization, and Generative Engine Optimization, in which Gradial helps brands structure web content for both human readers and the AI models that reference it. The analyst can report these three as areas Gradial was growing into with Claude, keeping in mind that the case study describes an expansion in progress rather than finished work.